Every service behind a regional bus operator's timetable app is paid for and tracked under one Azure subscription. A developer wants to add Claude to rewrite service-disruption notices in plain language, and he would like the new cost and the sign-in method to follow the same pattern.

Claude in Microsoft Foundry fits. It gives access to Claude models through Azure-native endpoints and authentication. Usage is billed in Claude Consumption Units, the billing unit for Claude on Foundry, and is paid through the Azure Marketplace. Costs are managed through the Azure subscription.

To begin, he opens the Foundry portal at https://ai.azure.com/, creates or selects a Foundry resource, which holds the security and billing configuration, and then creates a Claude deployment inside it. The resource name fills `{resource}` in endpoints such as `https://{resource}.services.ai.azure.com/anthropic/v1/*`.